**Comparison: "Recording" in Zoom Meetings and in Zoom Video SDK Sessions**

The Zoom plugin, kept under partner-built/zoom-plugin in Anthropic's knowledge-work-plugins GitHub repository, is a Claude plugin for planning, building and debugging Zoom integrations. Among its Video SDK (software development kit) examples for Linux is a short note titled "Cloud Recording (Video SDK vs Meetings)". The note separates two things that a customer may describe with the same word.

*Zoom Meetings.* Cloud recordings of Meetings are managed in two ways, according to the note: through the settings of the Meeting product and through REST APIs.

*Zoom Video SDK sessions.* A session built on the Video SDK has a lifecycle that differs from that of a Meeting. The note adds that some requests phrased as "recording" are actually "I want media output". This reading applies to some requests, and the note does not extend it to all of them.

*Where the comparison is used.* The note is intended for one situation: a person asks for "recording", while the real requirement is media output or export behavior in a Video SDK session. Its instruction is to clarify both sides of the comparison with customers, namely how Meeting cloud recordings are managed and how Video SDK sessions differ. That aim matches the plugin's wider purpose as its README describes it, which includes helping to choose the right Zoom surface for an integration.